**Checklist before submitting a large evaluation run to the Message Batches API**

Work through these checks before an evaluation suite goes out as an asynchronous batch from the Python SDK.

**1. Try a sample case on the Messages API.** Batch validation of each request's `params` object, which holds its Messages API parameters, happens asynchronously. The errors come back once the whole batch has finished processing, so a mistake repeated in every test case surfaces late. A direct Messages API call confirms the shape up front.

**2. Check the identifiers locally.** Each request's `custom_id` has to be unique and 1 to 64 characters long, built from letters, digits, hyphens and underscores.

**3. Use the SDK's request types.** Wrap the parameters in `MessageCreateParamsNonStreaming` and each entry in `Request`.

```python
import re
import anthropic
from anthropic.types.message_create_params import MessageCreateParamsNonStreaming
from anthropic.types.messages.batch_create_params import Request

cases = [("eval_001", "What is 17 + 25?"), ("eval_002", "Name a prime above 10.")]

ids = [case_id for case_id, _ in cases]
assert len(ids) == len(set(ids))
assert all(re.fullmatch(r"^[a-zA-Z0-9_-]{1,64}$", i) for i in ids)

client = anthropic.Anthropic()
message_batch = client.messages.batches.create(
    requests=[
        Request(
            custom_id=case_id,
            params=MessageCreateParamsNonStreaming(
                model="claude-opus-5-6",
                max_tokens=1024,
                messages=[{"role": "user", "content": prompt}],
            ),
        )
        for case_id, prompt in cases
    ]
)
print(message_batch)
```

**4. Compare the counts after submitting.** The returned batch includes `request_counts`, with `processing`, `succeeded`, `errored`, `canceled` and `expired`. For these two Claude Opus 5.6 requests, a new batch shows `processing` as 2 and 0 in each remaining field. Those zeros describe a batch that has just started and say nothing yet about validity.